Weeks after enabling a plugin, a freelance web developer named Ethan wants to find the endpoint address he entered during setup. He is about to search through his settings file for it.

Claude Code lists such values in the `/config` panel. The prompts he answered came from the plugin's `userConfig` options, and each option of each enabled plugin also appears in `/config` as a row. Ethan types `/config` and looks for the endpoint there.

If a row is missing, there are a few possible reasons. The rows require Claude Code v2.1.269 or later, so an older version won't show them. Options marked `sensitive`, such as a masked API token, are left out of the panel. So are `multiple` lists, the `string` options that hold an array of strings. The plugin also has to be enabled for its options to appear.